A logistics startup runs a fleet of support agents on Claude, and every setting lives in someone's head or in a setup script that only one engineer dares to run. The team wants its agent setup to sit in Git next to the application code, where changes get reviewed before they take effect.

The `ant` CLI handles this with `ant apply`, added in version 1.30.0 on September 3, 2026. It manages resources as code: agents, environments, skills, memory stores, and deployments are created and updated from files kept in the repository.

The workflow has three steps. Write one description of each resource in a file, run the command, and approve the plan that it prints.

```bash
ant apply
```

Because the plan is shown for approval, the engineer sees what the run intends to do and then accepts it.